**`mcp_server_url` and `expires_at` (Claude Managed Agents vault credentials, Ruby)**

`mcp_server_url` and `expires_at` are keys in the `auth` hash of an `mcp_oauth` credential, the OAuth credential type stored in a Claude Managed Agents vault. `mcp_server_url` identifies the MCP server to which the credential applies, such as Slack's at `"https://mcp.slack.com/mcp"`. `expires_at` is a timestamp string that records when the access token expires. The Ruby fragment below omits the nested `refresh` hash.

```ruby
auth = {
  type: "mcp_oauth",
  mcp_server_url: "https://mcp.slack.com/mcp",
  access_token: "xoxp-...",
  expires_at: "2026-04-15T00:00:00Z"
  # refresh: {...}
}
```